Although the session ID comes first in a URL like `GET /v1/sessions/{sid}/threads/{tid}`, the order flips when you fetch a Claude Managed Agents (beta) thread through the Python SDK. The thread ID is the positional argument, and the session is passed by keyword:

```python
thread = client.beta.sessions.threads.retrieve(thread_id, session_id=session_id)
```

Archiving a thread, listing its events and streaming its events use the same order, through `.archive`, `.events.list` and `.events.stream`. The exception is listing all of a session's threads, which needs no thread ID and is written `client.beta.sessions.threads.list(session_id)`.